**I'm annotating types in a reporting script. What do the organization analytics calls for connectors, plugins, skills and artifacts hit, and what does the Anthropic TypeScript SDK return for each?**

Each of the four has a `list` method under `client.organization.analytics` that sends a GET request to a path named after the resource and returns a matching page cursor type.

```ts
// GET /v1/organizations/analytics/connectors -> AnalyticsConnectorActivitiesPageCursor
await client.organization.analytics.connectors.list({ ...params });
// GET /v1/organizations/analytics/plugins -> AnalyticsPluginActivitiesPageCursor
await client.organization.analytics.plugins.list({ ...params });
// GET /v1/organizations/analytics/skills -> AnalyticsSkillActivitiesPageCursor
await client.organization.analytics.skills.list({ ...params });
// GET /v1/organizations/analytics/artifacts -> AnalyticsArtifactActivitiesPageCursor
await client.organization.analytics.artifacts.list({ ...params });
```

The resource names and URL segments are plural, while the type names use the singular: Connector, Plugin, Skill and Artifact.